**Q: I sign in to our servers as `DOMAIN\user`. From my Mac, Claude Desktop says "This computer's ssh refuses a backslash or dollar sign in user names". How do I get past it?**

The card means that Claude Desktop, on a macOS or Linux device, couldn't pass a user name like yours to the OpenSSH client. Select **View details** and match the last line:

* `needs the Include line in this file to use a full path`: open the file that the line names and write the `Include` path out in full, so that it starts with `/`.
* `couldn't find which system ssh_config this ssh reads`: try again.
* `couldn't write that file`: try again.

Of these three, only the first asks you to edit a file.